**Q: Is Badger Maps available for Claude, and what is it?**

Yes. Badger Maps (Standard) has a listing in the Claude marketplace on claude.com, at https://claude.com/marketplace/plugins/badger-maps-standard, and that page offers an "Add to Claude" option. The listing describes Badger Maps as "the #1 field sales platform," which is the listing's own wording for the product. Most of the page presents Badger AI, the AI layer of the Badger Maps platform, including its AI Route Planner, Automated Follow-Up Emails and Automated Scheduling Emails features. It ends with the names of the tools that Badger Maps (Standard) provides.